After a model upgrade, the "space remaining" meter in a podcast-transcript search tool shows plenty of room for collections that are really near the limit. The meter converts words to tokens using a ratio chosen long ago.

The ratio belongs to an older tokenizer, the component that splits text into tokens. Claude models before Claude Opus 4.7 fit about 750k words into 1M tokens. The current tokenizer, introduced with Claude Opus 4.7, fits roughly 555k words, or about 2.5M Unicode characters, into the same 1M tokens.

A 700k-word collection therefore passes the old estimate and exceeds the new one. The developer should base the meter on 555k words or 2.5M characters for the current tokenizer, and treat both as approximations rather than exact limits.